`list_skills()` and `get_skill()` are illustrative client-side Python wrappers in the non-normative SDK guidelines of SEP-2640, the Model Context Protocol (MCP) Skills Extension created 2026-04-23. `list_skills()` calls the `skills/list` method, handles pagination, and may return an empty result. `get_skill()` takes a skill's `SKILL.md` URI and calls `skills/get`, which returns that skill's entry whether or not the listing included it.

```python
skills = await client.list_skills()               # calls skills/list, paginating; may be empty
entry = await client.get_skill(
    "skill://acme/billing/refunds/SKILL.md")      # calls skills/get, listed or not
```